Eleven groups organize the settings that a user of Anthropic's IP Counsel plugin can adjust. They run from Company / who you are, IP practice profile, Risk posture and People, through Portfolio, Brand protection and Enforcement posture, to Clearance and FTO (freedom-to-operate work), OSS review (open source licenses), Workflow and Integrations. Together they form the map that Claude lists before asking which setting to change. The skill that presents this map is `/ip-legal:customize`, in the ip-legal plugin of the claude-for-legal GitHub repository.